A junior administrator at a law office has turned on **Omit resource parameter** for a managed MCP server in Claude Desktop that signs in through Microsoft Entra ID. In **Scope**, she typed only the scope's short name.

That shortcut can send the wrong token. Entra treats a scope with no Application ID URI prefix as a Microsoft Graph scope, so the MCP server could receive a token for Microsoft Graph. When the `resource` parameter is omitted, Claude Desktop names the API only through **Scope** and doesn't check that the scope belongs to the server.

She opens the app registration that represents the server's API and copies the Application ID URI shown under **Expose an API**. The full scope is that URI, a slash, and the scope name:

```
api://<api-app-id>/<scope-name> offline_access
```